**Q: What gets written to the config when Part 0 of ip-legal's cold-start interview finishes?**

Two sections are written and one is updated. Part 0 covers who is using the plugin and what is connected, and at its end the `cold-start-interview` skill of the ip-legal plugin in Anthropic's claude-for-legal repository tells Claude to write `## Who's using this` and `## Available integrations` into the plugin config. Their position is specified: immediately after the `## Company profile` section. Claude also updates `## Outputs` so that the work-product header is conditional on the user's role, following the practice profile template. The config lives at `~/.claude/plugins/config/claude-for-legal/ip-legal/CLAUDE.md`.